**What an MCP server can declare about itself**

The Model Context Protocol (MCP), in version 2026-07-28, gives servers a type called `ServerCapabilities` for stating what they support. The schema defines it under `server/discover`. It has seven known fields, and every one of them is optional: `experimental`, `logging`, `completions`, `prompts`, `resources`, `tools` and `extensions`. One of them, `logging`, is deprecated as of this protocol version. The seven names do not form a closed set, because any server is free to define further capabilities of its own.

For most fields, presence carries the meaning. A server that offers any tools to call includes `tools`, and a server that offers any prompt templates includes `prompts`. An empty object is the minimum baseline declaration in both cases. Each of the two also accepts an optional boolean named `listChanged`, which says whether the server supports notifications when the corresponding list changes.

The `completions` field appears when the server supports argument autocompletion suggestions, and its baseline form is likewise an empty object.

A server with prompt templates, autocompletion and a tool list that it reports changes to could declare:

```json
{
  "completions": {},
  "prompts": {},
  "tools": {
    "listChanged": true
  }
}
```

Here the server offers prompts at baseline only. Writing `"prompts": { "listChanged": true }` would add support for prompt list change notifications, and writing `"tools": {}` would reduce the tools entry to its baseline.

The `experimental` field has a different shape. It maps string keys to JSON objects, and it holds the experimental, non-standard capabilities that the server supports.